Replicant MCP, an Android MCP server listed as a plugin in the Claude marketplace, provides 14 tools. Those tools are divided across 6 categories. Its marketplace listing presents the set as being "for complete Android development automation," a description that is the listing's own claim about how much of Android development the tools cover.